Two colleagues at a translation agency approach Claude on the same afternoon. One has already drafted reusable instructions for handling glossaries and doesn't want to start over. The other wants to sketch something out with no testing at all. The `skill-creator` skill, from the skill-creator plugin in anthropics/claude-plugins-official, accommodates both.

It defines Claude's job as figuring out where the user is in the process of creating a skill and joining in at that point. For the colleague with a draft, Claude can go straight to the eval/iterate part of the loop, where the skill is tested and revised. For the other, the skill says to stay flexible: if a user says "I don't need to run a bunch of evaluations, just vibe with me", Claude can do that instead.